**I'm budgeting the move to Claude API version `2026-10-21`. We have agents in TypeScript and Ruby. Is there anything about history summarizing in the tool runner that I need to plan for?**

Yes. Compaction, the step that summarizes a long conversation, changes hands. The TypeScript and Ruby SDK versions that use `2026-10-21` remove client-side compaction from the tool runner. Under the old design, the SDK made an extra request from your side to produce the summary. Server-side compaction takes its place: the summarizing happens inside the API, so the client sends no separate request for it.

Look for `compactionControl` in TypeScript and `compaction_control:` in Ruby. Each use becomes a `compact_20260112` edit in `context_management`, sent with the `compact-2026-01-12` beta.